# Decision guide: one blocked skill, and a request to disable scanning

A member of a Claude Enterprise organization asks an Owner to turn off skill and plugin security scanning because a skill they need is marked **Blocked**.

**What the mark means.** Scanning exists on the Enterprise plan to catch skills and plugins that misuse their access, such as one that ships files to a service nobody chose, and to stop those that fail from being used. **Blocked** is the mark for a Failed result. Its banner shows the reason if the scan recorded one.

**Option 1: deal with that skill alone.** The member can change the files according to the banner's reason and upload them again. Otherwise the blocked version stays unusable unless someone allows it, which should happen only after reading the files and trusting the source.

**Option 2: turn scanning off.** The switch is **Skill and plugin security scanning** under **Policy** in **Organization settings**, or **Plugin security scanning** where **Policy** is its own page. Owners, Primary Owners, and people with a custom role that has **Libraries** set to **Can manage** can change it. Two consequences follow:

- Members can use the skills and plugins that the scan blocked, not just the one in the request.
- Switching scanning on again does not start a scan of versions added during the gap.

For a single disputed skill, the first option leaves the other blocks in force.